Cowork tasks in the cloud, scheduled tasks included, don't move when a personal Claude account migrates to a Team or Enterprise organization. Download any files or outputs you want from them first. On Pro, Max, and Ultra plans, tasks started since October 6, 2026 run in the cloud, even when started in Claude Desktop. They appear beside your chats, which makes them easy to mistake for chats that will move.